**Q: I'm building a product carousel as an MCP App. I want cards to slide right off the phone's edges while swiping but not stop half under them. How?**

Use borderless mode by setting `_meta.ui.prefersBorder` to `false`. In Claude, borderless content runs edge-to-edge without host padding, which works well for carousels and other horizontally scrolling content that should bleed to the screen edges while moving. Left unset, content is bordered on mobile.

Then take `safeAreaInsets.left` and `safeAreaInsets.right` from `hostContext`, both pixel values, and apply them as `scroll-padding-inline` on the scroll container. Cards at rest stay clear of the device edges, yet they can still scroll underneath them during a swipe.